Certification is the first quality clause in the list kept by the supplier-quote-request skill of the Claude for Manufacturing plugin, where quality clauses are the requirements a supplier must meet to be allowed to ship a part. It obliges the supplier to hold a current registration to the applicable standard. The skill names three such standards: ISO 9001 for general work, AS9100 for aerospace and IATF 16949 for automotive.